**Allow API keys to perform sensitive actions** should stay on only while something depends on it. This Claude Console setting lets API keys send sensitive Admin API requests, the ones that can change access, weaken protections, or move data, and it extends the same power to anyone who finds a leaked key. Turn it off on the Security page once nothing needs it.